A researcher was midway through comparing Claude Code runs made in fast mode when she updated to version 2.1.142. Her earlier runs used Opus 4.6, and she wanted the remaining ones on the same model so that the comparison stayed fair.

The update had changed the default. Claude Code 2.1.142, released May 14, 2026, switched fast mode to Opus 4.7 by default; it had previously used Opus 4.6. The release also provided an environment variable to pin fast mode to Opus 4.6:

```
CLAUDE_CODE_OPUS_4_6_FAST_MODE_OVERRIDE=1
```

Setting that variable in the environment where she started Claude Code kept fast mode on Opus 4.6 for the rest of her runs. Without it, fast mode in 2.1.142 used Opus 4.7.